A medical writer has been asked to summarize the evidence for a treatment by Friday. He needs to find late-stage studies, pull together review papers that pool many studies, and see which articles are freely readable.

The Arca Life Sciences plugin for Claude, listed as Arca FDA, Trials & PubMed, searches both kinds of material. On the clinical side it covers ClinicalTrials.gov clinical trials, including phase 3 trials and clinical evidence. On the literature side it searches PubMed and Europe PMC biomedical literature, including systematic reviews, meta-analyses, citation counts and open access papers. If the summary needs population-level context, its public health research includes CDC data. Filters vary by source and missing metadata is reported, so he may need to narrow trial searches and paper searches in different ways.